Moving existing request code to Claude Haiku 5.5 involves checking which parameters that code sends, in addition to setting the model ID to `claude-haiku-5-5`. Three parameters belong outside requests to this model, and Anthropic's guidance is to leave them out. The ones to remove from the request are `temperature`, `top_p`, and `top_k`.